**Designing a table for Security posture controls. Which column is safe as the key, and can I make the recommended value NOT NULL?**

Key on the identifier, and leave the recommended value nullable. In claude.ai Security posture, a control is one recommended setting or practice, such as single sign-on. Every control has a display name and an identifier, and the identifier (for example `sso_enabled`) is identical for all organizations. If your table holds several organizations, pair it with your organization column.

The current value (`current_value`) and the recommended value (`desired_state`) are optional by nature: a control can have them, but not all do. An information-only control such as `allowed_invite_domains` has no recommended value at all, so a NOT NULL constraint on `desired_state` would reject it.